Message batch requests and billable code execution requests are two categories that Linked billing can't charge to a customer. Linked billing is a beta Claude Platform OAuth feature that lets a customer's Claude organization pay for Claude API usage in your app. For both categories, send the request as one that your own organization pays for. There is an exception: an organization that Anthropic has limited to billing customers must bill every model request to a customer, so the advice to pay for a request itself doesn't apply to it.